**An intern on our team has Claude Viewer. Could they accidentally wipe or alter a vault on Claude Models on Google Cloud (Anthropic managed)?**

Not with that role alone. `roles/claude.viewer` holds two vault permissions, both read-only: `vaults.list` for `GET /v1/vaults`, and `vaults.get` for reading a vault and its credentials, whose secret fields are never returned.

The permissions that change vaults sit only in `roles/claude.user` and `roles/claude.admin`. They are `vaults.create` (`POST /v1/vaults`), `vaults.update`, `vaults.archive` and `vaults.delete` (`DELETE /v1/vaults/{vault_id}`). If the intern calls a route that needs one of them, Google Cloud IAM rejects the request with an HTTP 403 error. Moving the intern up to Claude User would grant all four at once, deletion included.